The owner of a two-van plumbing firm links his bookkeeping account during setup and expects a first look at his cash position. Instead, QuickBooks answers that some company details are missing.

Anthropic's Small Business plugin plans for this case in its onboarding skill, smb-onboard. QuickBooks can return the status `profile_info_required`, which means business_name or industry is missing. The skill tells Claude to call the `quickbooks-profile-info-update` tool with the owner's business name, taken from interview question 1 ("What kind of business do you run? Give me the one-liner."). After that, Claude runs `cash-flow-snapshot`, the recipe that serves as the first real demonstration for an owner with an accounting ledger connected.

The instruction is explicit about the order: "Do not skip the recipe — collect the missing info first." For the plumber, the missing profile field is a step to complete before the snapshot, and the snapshot still runs.